**`isDesktopExtensionEnabled` and `isDesktopExtensionDirectoryEnabled` with the allowlist**

`isDesktopExtensionEnabled` and `isDesktopExtensionDirectoryEnabled` are Claude Desktop enterprise policy keys, available to Team and Enterprise administrators, that turn on extensions and access to the extension directory. They also decide whether the in-app allowlist can work, because policy controls applied at the user-machine level override that allowlist. Neither key may be set to "false" if the organization wants to use the allowlist, which needs them in order to populate the available registry.